To have members' new and edited custom Agent Skills checked automatically for malicious behavior, a Claude Enterprise organization changes one setting. The check then runs on Skills uploaded or edited from that point on in claude.ai or Claude Cowork. It skips Claude API uploads and Skills that were already present, and it doesn't apply under certain data handling configurations such as zero data retention. In claude.ai, open **Organization settings**, go to Policy settings (https://claude.ai/admin-settings/plugins/policy), and turn on **Plugin security scanning**.